A capability-first start means implementing with Claude Opus 5.6 because the task is complex and intelligence matters most. The approach suits complex reasoning, scientific or mathematical applications, and tasks that require nuanced understanding. It also suits advanced coding and high-autonomy agentic work on Claude Platform, along with any application in which accuracy outweighs cost considerations.